**Q: We've had a working Claude Managed Agents client for a while. If I enable async tools on new sessions, can I leave the client code untouched?**

Possibly not. In a session with async tools (beta), the agent keeps working while its tool calls run, and your client must answer each call that waits on you when that call's event arrives. A call waits on you while it needs a confirmation or a result from your application or, in a self-hosted sandbox, from your worker. Check when your current client sends those answers, and update it if it doesn't respond as each event comes in. The event types are the ones you already handle, but events from other work can come between a call and its result.